**A missing Premium option or a purchase prompt during reassignment**

Two things can interrupt a move to Premium on a legacy seat-based Claude Enterprise plan with Standard and Premium seat types. When the option doesn't appear at all, the plan owns no seats of that type, and a seat must be bought before anyone can be assigned to it. When a prompt to purchase an additional seat appears, the plan does have Premium seats but every one is taken. Both outcomes come from the Tier dropdown in Organization settings > Members, which lists only the seat types that the plan owns.